After a company acquired a small mobile studio, its Claude Owner added the studio's GitHub organization to the allowed list. The developers report that Code Review does nothing on their repositories, and the Git providers page shows **Not linked** beside the account.

Allowing an account permits a link but doesn't create one. Someone who owns the account on GitHub has to link it, and there are two ways on Team and Enterprise plans. With an Owner connection, that person is an Owner or Claude Ship admin who clicks **Connect** or **Add organization** on the Git providers page and installs the Claude GitHub App.

With a member connection, the order matters. The studio's founder, who owns the GitHub organization, first installs the Claude GitHub App on it from github.com/apps/claude/installations/new. She then signs in with GitHub from Claude, which can link the account.